A sequence name typed by a user may match nothing in Apollo.io, or it may match several outreach sequences. For either case, the `sequence-load` skill in the Apollo plugin for Claude Code and Cowork directs Claude to list every available sequence by Name, ID and Status and let the user choose. The lookup that comes first passes the name as `q_name` to the tool `mcp__claude_ai_Apollo_MCP__apollo_emailer_campaigns_search`.